An administrator prepares a new laptop for an engineer and creates the account as `jlee`, while the old one was `jenny`. If she then copies the engineer's Claude Desktop on third-party (3P) data across, Code sessions, scheduled tasks, plugins, and project folders stop working, because a copy needs the same OS user name and home-directory path. She recreates the account to match; an export and import is the route when the name or path must differ.

The new laptop also needs the same platform (macOS, Windows, or Linux) and CPU architecture, and the same Claude Desktop version or a newer one. Anything the configuration relies on for credentials has to be set up as before, for example a credential helper or other helper script, an AWS named profile, or a Google Cloud credentials file.